**Q: My understanding is that Claude won't pick Sora 2 by itself when it runs the QuickDesign skill, and that I have to ask for it by name. Is that right?**

Yes. In the QuickDesign CLI skill from the claude-plugins-community repository, Sora 2 is used only on explicit user opt-in, for example when you say "use Sora 2". Its role is narrow: cinematic single-shot clips where audio quality drives the choice, at lengths of 4, 8 or 12 seconds. The model card that Claude reads for it is `models/sora2-i2v.md`. Without that opt-in, UGC, talking-avatar, promo and explainer requests go to the skill's default video model, Seedance 2.0 R2V.